**How many connectors a tunnel needs, and where they point**

Three MCP servers behind a Claude Enterprise MCP tunnel need three entries in claude.ai, one for each server. Deploying a further install of that same tunnel adds no entry for a server that already has one. To work out the address for a server, start with its route name, add the tunnel domain copied from the tunnel's page, and finish with the server's path. The result looks like `https://docs.abc123.tunnel.anthropic.com/mcp`, and it's the URL of that server's custom connector.